On-call engineers chat with a Go bot that searches their runbooks, and each search yields a big block of text that later requests carry along. The bot's author needs to know what the tool function should return to get that text cached.

With the Go SDK's tool runner (beta), `toolrunner.NewBetaToolFromJSONSchema` takes a name, a description and a handler. The handler returns an `anthropic.BetaToolResultBlockParamContentUnion` plus an error. For prompt caching, fill `OfText` with a pointer to a text block whose `CacheControl` field holds the ephemeral marker:

```go
searchDocuments, err := toolrunner.NewBetaToolFromJSONSchema(
	"search_documents",
	"Search documents for relevant information.",
	func(ctx context.Context, input SearchDocumentsInput) (anthropic.BetaToolResultBlockParamContentUnion, error) {
		return anthropic.BetaToolResultBlockParamContentUnion{
			OfText: &anthropic.BetaTextBlockParam{
				Text:         fmt.Sprintf("Found 3 documents matching: %s", input.Query),
				CacheControl: anthropic.NewBetaCacheControlEphemeralParam(),
			},
		}, nil
	},
)
if err != nil {
	log.Fatal(err)
}
```

`SearchDocumentsInput` is the bot's input type, with a `Query` field. The marker sits on the inner block because the outer `tool_result` block's `cache_control` is not currently settable through the Go runner.